`thinking_mismatch_allowed` differs from `thinking_dropped` on two points: delivery and billing. Both are entry types in the Claude Messages API's `input_transformations` field (beta header `thinking-binding-controls-2026-08-01`). The first marks a thinking block that failed the preserved-thinking prefix check, meaning the history before it had changed, yet was passed to the model untouched and billed; this is possible on Claude Fable 5.1 with `prefix_mismatch_behavior` unset. The second marks a block that the API removed, and a removed block is never billed, regardless of which `reason` the entry gives.